**Seeing what a memory store contains**

To find out which text documents are saved in one particular memory store, take the store's ID, which begins with `memstore_`, and place it in the URL of a GET request between `/v1/memory_stores/` and `/memories`. That ID fills the path parameter named `memory_store_id`, and each call covers only that store. This operation is List Memories, a beta endpoint of the Claude API, and its full route is `GET /v1/memory_stores/{memory_store_id}/memories`.